**Pasted a link for @Claude in Slack and got "request was blocked." Yesterday it claimed it had no internet access. What am I supposed to do?**

Those replies, along with one saying the website isn't allowed, come from the same situation in Claude Tag and have the same fix:

1. Send the link you tried to open to your admin, the person who manages your organization's Claude account at claude.ai.
2. While you wait, ask Claude to search for the page instead. A search often brings back enough of the content to answer your question.
3. After the admin has allowed the website, retry.
4. If the link is still blocked after that, start a fresh thread.